"Seven security projects for defenders to start now" is an Anthropic article by Cybersecurity Lead Michael Moore, dated December 18, 2026. Its seven projects are observability, estate map, resilience, patching, security review, incident response, and post-quantum cryptography (PQC). The article argues that all of them will take time, which is the reason to start them now, and that each should get a named owner, a budget line, and a metric to track.